The data handling terms for async tools in Claude Managed Agents apply to three endpoints: `/v1/agents`, `/v1/sessions`, and `/v1/environments`. Async tools are a beta feature, available on select models, that lets an agent keep working while its tool calls run. On these endpoints the HIPAA status is "Not eligible". The zero data retention (ZDR) status is also "Not eligible", with a single exception for self-hosted Managed Agents under Legacy ZDR.